Deleting a file removes its content from Anthropic's Compliance API, but it does not erase the history of that file. A developer who gets a 404 on the file can no longer fetch what it contained, yet can still find the activities that were recorded for it. Those records are kept for a 6-year retention window in the Activity Feed.